`tool_choice: {"type": "auto"}` is the Messages API setting that replaces forced tool use (types `any` and `tool`) on Claude Sonnet 5.6. Under `auto`, Claude Sonnet 5.6 can reply without calling the tool, and your code must handle that outcome. Pair the setting with a prompt that says when the tool should be used. Also mark the tool `strict: true` to enable strict tool use, and give every object in its schema `additionalProperties: false`. Strict tool use accepts only a subset of JSON Schema.